**What `differentiation.json` fixes**

In Anthropic's k12-lesson-differentiation skill, `differentiation.json` fixes what the document set contains. It covers the teacher plan and the three tier documents, and within them every task, scaffold, answer space, vocabulary item and teacher note. It also sets the exact wording of anything that appears in more than one document. As a result the plan and the tiers cannot disagree, and the skill's rule R6 (same context, same core tasks across tiers) holds by construction, whichever way the documents are made.